**Claude Platform OAuth: what it is and when it applies**

Claude Platform OAuth is the mechanism through which a person uses their Claude account to approve something that a developer's product requests. It is aimed at products whose audience already uses Claude. Such users may prefer to register without creating another password, or a business customer may prefer to have its usage charged to its own Claude organization.

Two features show what the mechanism makes possible. Signing in with Claude lets a product's users both create an account and log in by using their Claude account. Linked billing lets a product's customers pay for the Claude usage inside that product through a Claude organization of their own. The first concerns how a user gets into the product, and the second concerns who pays for Claude requests.

Many developers need neither feature. A team that calls Claude for its own product, authenticating with its own organization's credentials, has no need for an OAuth app, which is the registration with Anthropic that Claude Platform OAuth uses to represent a product.

Anthropic offers Claude Platform OAuth as a Beta Service. The term means prerelease software, provided under the developer's agreement with Anthropic (the Commercial Terms of Service are one example of such an agreement) together with the Service Specific Terms. During the beta, the endpoints, the parameters and the behavior can all change, and the service might not be suitable for production use.